**Forum thread: "I sent text to my agent from Go. Where is the answer?"**

**Question.** I have a Claude Managed Agents session and the Go SDK (beta). I want to send one line of text with `client.Beta.Sessions.Events.Send` and print what the agent says. Do I read the reply from the value that `Send` returns?

**Accepted answer.** Read it from the event stream. `Send` gives back a result and an error, and the streaming pattern ignores the first and checks the second inline. Open the stream before sending, because it delivers only the events that occur after it opens.

```go
stream := client.Beta.Sessions.Events.StreamEvents(ctx, session.ID, anthropic.BetaSessionEventStreamParams{})
defer stream.Close()

if _, err := client.Beta.Sessions.Events.Send(ctx, session.ID, anthropic.BetaSessionEventSendParams{
    Events: []anthropic.BetaManagedAgentsEventParamsUnion{{
        OfUserMessage: &anthropic.BetaManagedAgentsUserMessageEventParams{
            Content: []anthropic.BetaManagedAgentsUserMessageEventParamsContentUnion{{
                OfText: &anthropic.BetaManagedAgentsTextBlockParam{
                    Text: "List the open TODO comments",
                },
            }},
        },
    }},
}); err != nil {
    panic(err)
}
```

Your line of text sits inside two unions, which are structs where an `Of...` field selects the variant. The outer one, an element of `Events`, declares a user message through `OfUserMessage`. The inner one, an element of that message's `Content`, declares a text block through `OfText`.

To print, loop on `stream.Next()`, take `stream.Current()`, and switch on `AsAny().(type)`. What you read depends on the case:

- `BetaManagedAgentsAgentMessageEvent`: range over `event.Content` and print each `block.Text`. This is the reply.
- `BetaManagedAgentsAgentToolUseEvent`: `event.Name` tells you which tool the agent is using.
- `BetaManagedAgentsSessionStatusIdleEvent`: `event.StopReason.Type` gives the stop reason, and `"requires_action"` means that the session is waiting on you.
- `BetaManagedAgentsSessionErrorEvent`: `event.Error.Message` holds the error text.